A newly promoted area lead will chair tomorrow's morning meeting and asks what order the page follows.

On the Operations Command Center dashboard, published by the morning-plant-pulse skill in Anthropic's Claude for Manufacturing plugin, the Today panel opens with the `safety:` lines and any safety-flagged diagnosis record. The freshness banner comes next, never as a footnote. Today's actions follow, each with issue, impact, next step, owner role, and whether it is a decision, an investigation or an observation. After those come output against plan, OEE with its three components shown separately, downtime ranked both ways (by minutes and by frequency), priced losses, and exceptions with a traced reschedule move per significant exception. The panel ends with "Blocked — safety status unknown," the numbered data-problems table with its count, and "Checked, nothing wrong", which sits outside that count.